Error handling for Admin API sensitive actions in a Claude Console organization has two coded failures to tell apart. Using an API key where an access token is expected produces a 403 whose code is `api_key_sensitive_actions_disabled`. Attempting a change that would leave the organization with no admin produces a 400 whose code is `cannot_remove_last_rbac_role`, and the fix is to make someone else an admin first. In both cases the handler reads the code from the response's `error.details.error_code`.